**Q: We're thinking about tightening our risk setting and adding another person for escalations. What would those edits do in the AI Governance plugin?**

The `/ai-governance-legal:customize` skill in Anthropic's claude-for-legal repository uses both edits as examples of the downstream explanation Claude should give. For moving risk posture from middle to conservative, the sample wording is: "I'll flag more use cases as conditional rather than approved, surface more AIA follow-ups, and recommend more conservative vendor AI redlines." AIA stands for AI impact assessment.

For a new escalation contact, the example says that every skill that routes escalations will include that person on the relevant risk bands. It names three such skills: `/use-case-triage`, `/vendor-ai-review` and `/reg-gap-analysis`.